Before touching the prompt of her greeting-card writing assistant, a print shop's developer copies the old text into a notes file and waits until no customer is mid-conversation. When a rewrite goes badly, she pastes the old text back from her notes.

Agent versioning in Claude Managed Agents replaces that routine in three ways. It gives reproducibility, since a session (a stateful interaction with an agent) can be pinned to a known-good configuration. It gives safe iteration, because updating the agent doesn't break sessions already running on the old version. It also gives rollback: if a new system prompt regresses, she pins new sessions back to the prior version while debugging.

With the Python SDK, pinning to version 3 looks like this:

```python
session = client.beta.sessions.create(
    agent={"type": "agent", "id": agent.id, "version": 3},
    environment_id=environment_id,
)
```